**`order_by` and `order` on the per-user token usage report**

`order_by` chooses the metric that ranks users on `GET /v1/organizations/analytics/user_usage_report`, the legacy Claude API per-user token report for Claude Enterprise organizations. The options are `total_tokens`, `output_tokens`, `requests` and `uncached_input_tokens`, with `total_tokens` as the default. Its companion `order` sets the sort direction to `desc` or `asc` and defaults to `desc`. This request ranks users by request count, lowest first:

```
GET /v1/organizations/analytics/user_usage_report?starting_at=2026-03-01T00:00:00Z&order_by=requests&order=asc
```